**Giving Claude Opus 5.6 a harder problem from TypeScript**

A puzzle with several steps calls for more thinking than Claude Opus 5.6 does at its default `medium` effort, and the developer may also want to read that reasoning. In the Claude API TypeScript SDK, both needs are covered by the ordinary message call. Raise the effort to `high`, opt in to summarized thinking text, and pass everything to `client.messages.create`:

```typescript
import Anthropic from "@anthropic-ai/sdk";

const client = new Anthropic();

const response = await client.messages.create({
  model: "claude-opus-5-6",
  max_tokens: 16000,
  thinking: { type: "adaptive", display: "summarized" },
  output_config: { effort: "high" },
  messages: [
    { role: "user", content: "Two trains leave 300 km apart at 70 and 80 km/h toward each other. When do they meet?" },
  ],
});
```